**Worked example: mapping a webinar integration to Zoom Accounts API endpoints**

A developer using the Zoom plugin for Claude wants an integration that adjusts an account's webinar registration settings and later reports on how webinars went. The path names come from the Accounts reference in the plugin's rest-api skill, since that file exists for endpoint discovery and inventory. The skill's `examples/` folder can help with orchestration patterns, but the reference says it is not the canonical source of path names.

**Registration settings.** The integration reads the current values with `accountSettingsRegistration` and updates them with `accountSettingsRegistrationUpdate`:

```
GET   /accounts/{accountId}/settings/registration
PATCH /accounts/{accountId}/settings/registration
```

**Webinar reporting.** The Dashboards paths for webinars are built the same way as those for meetings:

```
GET /metrics/webinars
GET /metrics/webinars/{webinarId}
GET /metrics/webinars/{webinarId}/participants
GET /metrics/webinars/{webinarId}/participants/qos
GET /metrics/webinars/{webinarId}/participants/{participantId}/qos
GET /metrics/webinars/{webinarId}/participants/satisfaction
GET /metrics/webinars/{webinarId}/participants/sharing
```

In order, these list webinars, get one webinar's details, get its participants, list participant QoS (quality of service), get one participant's QoS, get post-webinar feedback (`participantWebinarFeedback`) and get sharing/recording details.

**Other metrics.** Should the report grow, further `GET` endpoints exist outside the webinar family. `/metrics/client_versions` lists client versions, `/metrics/chat` gives chat metrics, `/metrics/crc` gives CRC port usage and `/metrics/quality` gives meeting quality scores. Zoom meetings client feedback is available at `/metrics/client/feedback` and `/metrics/client/feedback/{feedbackId}`. The developer keeps `/metrics/client/satisfaction`, which lists client meeting satisfaction, distinct from the webinar `/satisfaction` path shown above.